Asking Claude to argue as persuasively as possible that a rival will win and the founder's startup will not is a way to test whether supposed differentiators are really defensible. The exercise counters a startup-specific habit in which founders, absorbed in their own vision and execution, consistently give too little weight to others working in the same space. In "The Founder's Playbook: Building an AI-Native Startup," Anthropic calls that habit "competitor neglect."